**Questions and answers: when Claude Team plan seat changes reach the bill**

*When is a newly added seat charged?*
Immediately, at an amount prorated to the billing cycle. An Owner or Primary Owner buys it in Organization settings > Organization and access: "Manage" under "Total seats," "Add or change seats" in the "Seat breakdown" modal, the "+" beside Standard or Premium, "Next," the confirmation box, and finally "Confirm & purchase."

*Is that the only place to buy one?*
No. A seat can also be purchased while adding a new member. The seat type selector there shows only types the plan already owns, and it prompts for a purchase when every seat of the chosen type is assigned.

*Does removing a member produce a refund?*
It produces no immediate credit or refund. The vacated seat can be assigned to someone else. Paying less requires lowering the total seat allocation, meaning the number of seats that the plan includes.

*How is the allocation lowered, and when does it apply?*
An Owner or Primary Owner frees the seats if necessary by removing or reassigning members, then follows the same path as a purchase but clicks the "-" beside the seat type. The final button is still "Confirm & purchase." The smaller count applies from the next renewal, or the annual renewal date on an annual plan, with no prorated refund at submission.

*What about moving a person from Premium down to Standard?*
That change also waits for the next renewal (the annual renewal date for annual plans), and submitting it yields no prorated refund. The member ends up with lower usage limits.